Ploy is an AI marketing platform, available as a Claude marketplace plugin, whose listing names two kinds of page work. It says Ploy can build and update web pages that match the user's brand. It also says Ploy can create personalized landing pages, which are meant for campaigns and for target accounts. Both capabilities are claims made in the listing, and using them in Claude begins with connecting a Ploy account.